How long ago did you create the Claude Platform organization? That question decides whether retrying is the fix when the Verification Portal can't find the organization for a linked AWS account, Google Cloud project, or Azure subscription. A recently created organization may not be found straight away, so the step is to click **Refresh** again in a few minutes. The retry is given only for that recent-creation case. The message that goes with this situation reads “No Claude Platform organization was found for this account”.